**I expected `input_transformations: []` on the probe's clean turn-two request and got a `thinking_dropped` entry. Is the API being flaky?**

Suspect your request path. The honest replay in the `drop_block_probe.py` self-test resends the conversation with no edits, so on a model with preserved thinking the block's signature should still match the history before it. A drop means something between the probe and the API is already changing that history. Typical culprits are a proxy, an SDK middleware or a serializer. Stop measuring at this point and treat the rewrite as your first finding. Save both self-test responses, honest and edited, for the report.